**A human reply in a cached Mythos or Fable session**

An analyst interrupts an agent between tool calls and types a correction. If the agent runs with thinking enabled on Mythos Preview, on Claude Mythos 5, 5.1 or 5.2, or on Claude Fable 5, 5.1 or 5.2, that typed, non-tool-result message does not break the cached conversation history on the Claude API. Nothing is removed from earlier turns, so the prefix that prompt caching matches on is unchanged. The behavior needs no setting, because all seven models preserve previous-turn thinking blocks by default.